Existing refresh tokens survive, and the ID token's `sub` claim keeps its value, when an app in the Sign in with Claude beta moves from ES256 to RS256 or back. What does change is the signature, both for new sign-ins and for refreshes. The control responsible is the Claude Console's **ID token signing algorithm** setting.